**"Reconnect only on 5xx" keeps killing my listener**

*My rule for a Claude Managed Agents (beta) event stream in Python: status 500 or above reconnects, anything else re-raises. It still dies sometimes. What am I missing?*

For one thing, errors that arrive inside the stream. An error event delivered mid-stream surfaces as an `APIError` with status 200, which your rule treats as fatal. Anthropic's reference loop (Python 3.11+, `anthropic` 2.19.0+) defines the fatal range instead:

```python
except APIError as error:
    status = getattr(error, "status_code", None) or 500
    if 400 <= status < 500 and status not in (408, 409, 429):
        raise
    print(f"Stream failed, reconnecting: {error}")
```

Status 200 is outside 400 to 499, so the loop waits 1 second and opens a new stream. The same goes for 408, 409 and 429, which your rule also re-raises.